The day before launch, team lead Nandini has a list of problems with how her MCP server's JSON description is hosted and time to fix only some of them.

The grading in **Server Card Hosting Checks**, part of the MCP Inspector web client since version 2.21.0, sorts them. A Server Card is the static document describing a remote MCP server. Failures mark requirements that were missed, such as a schema error or a missing CORS header. Warnings mark recommendations that the host missed, such as a wrong media type, plain HTTP or a different `Cache-Control`. Nandini can therefore start with the failures.

The grades follow the ext-server-card discovery guidance. Where that guidance leaves a choice, they follow the `sep-2127-server-card` conformance scenario.